A developer of an email-drafting add-on builds a usage chart from her Claude traces. Her query adds up the token counts on every span in every trace, and the totals come out well above what she expected.

The cause is how OpenTelemetry traces for the Claude API record usage. A span is one step in a trace, and a single request produces several. With SDK and API tracing both on, a Messages API request has an `anthropic.messages.create` client span from the Anthropic SDK, a server span of the same name from the API, and `anthropic.model_request` spans below that.

A request's token usage is present on several of its spans. An unfiltered sum therefore counts the same tokens more than once. Her query needs to count each token once, following the Counting tokens guidance for OpenTelemetry tracing, instead of totaling all spans.